Freelancers using a command-line helper for fixing WordPress themes are startled when it starts opening files without a word, and those who step away come back to a last message that makes little sense alone. The helper runs on Claude Fable 5.2.

A short addition to the system prompt addresses the beginning, middle and end of the turn:

```text
Before you start, say in a line what you're about to do; brief updates while you work help the user follow along. Close with a short recap that stands on its own (what you found, what you did, and what's next), so a reader who only sees the last message has the full picture.
```

When Anthropic tested this on coding tasks, Claude Fable 5.2 wrote a message ahead of its first tool call in every run. The price was about 20 percent more output tokens per task. Apply the changed system prompt to new conversations only.